Silence in a written license grant can have different effects depending on governing law. A common-law jurisdiction may fill that silence by reading in an implied license, whereas a civil-law jurisdiction tends not to. This distinction is stated in `/ip-clause-review`, the skill for reviewing IP clauses in the ip-legal plugin of Anthropic's claude-for-legal repository, which tells Claude to flag agreements where the implied license question arises.